# Method and path of the Claude Tag Detach Bundle endpoint

The Detach Bundle endpoint, a beta organization endpoint for Claude Tag in the Claude API, uses the HTTP method DELETE on this path:

```
DELETE /v1/organizations/claude_tag/bundles/{bundle_id}/targets/{target_id}
```

Two path parameters fill it in: `bundle_id`, the Bundle's identifier, and `target_id`, the Bundle Target's identifier. Calling it detaches the Bundle from a Slack channel or a Slack workspace.